**Q: Where does the `auto` permission setting go when I define tools for a Claude Managed Agents agent in PHP? I tried looking for it on the session.**

Set it on the agent's toolset, as the toolset default. In the PHP SDK (1.0.0+), wrap `BetaManagedAgentsAutoPolicy::with()` in the default config object. All three classes below come from `Anthropic\Beta\Agents`:

```php
$toolset = BetaManagedAgentsAgentToolset20260401Params::with(
    defaultConfig: BetaManagedAgentsAgentToolsetDefaultConfigParams::with(
        permissionPolicy: BetaManagedAgentsAutoPolicy::with(),
    ),
    configs: [
        BetaManagedAgentsWebFetchToolConfigParams::with(enabled: false),
        BetaManagedAgentsWebSearchToolConfigParams::with(enabled: false),
    ],
);
```

The two web config classes share that namespace. Put `$toolset` in the `tools` array of `$client->beta->agents->create()`. Under `auto`, a tool call can pause and wait for approval, and the loop in your application that reads session events has to answer it. Answer `deny` if nobody is watching the run, and never answer `allow` to every paused call.